Claude Tag's standing on-call instruction, the message sent once in the on-call channel to give Claude the alert triage job, should cover three points. It says who to mention when something breaks, such as whoever is on call. It states that Claude waits for a person's approval before a rollback. It also links the runbook and the owner list, if those are not already in the channel. Claude saves this message and investigates each paging alert that tags it afterward.